Hana registered her bakery-orders MCP server in claude.ai under the shop's short domain, which her web host forwards to the `www.` address. The connection fails with "Authorization with the MCP server failed," although her tokens look valid.

The forwarding is the likely cause. When a Claude connector's registered URL redirects to another hostname, Claude drops the `Authorization` header as it follows the redirect. The redirect target receives an unauthenticated request and returns `401`, and the connection fails with that message. This applies to `301`, `302`, `307`, and `308` redirects to a different host.

Hana can confirm it by checking the status and `Location` header:

```bash
curl -sI https://your-server.example.com/your-mcp-path
```

A `3xx` status pointing at a different host identifies the URL she should register: the one her server actually listens on. Region routing and vanity-domain-to-CDN redirects cause the same failure.